Claude Teams and Enterprise customers are the ones who can add Claude to a Slack channel. On August 13, 2026, Anthropic announced as "live today" an update giving Claude channel-wide context for deciding when to act and when to stay out of the way. From that date the update was available across Claude Tag, the product those customers use to work with Claude in Slack.